When a re-run of the MCP tunnel setup component declines to rotate the tunnel token, a version number that stayed the same is one cause to check. On Claude Platform MCP tunnels (research preview) deployed by Docker Compose with programmatic access, rotation requires that integer to be incremented, for example from 1 to 2. The edit belongs in `docker-compose.yaml`, where it persists for future runs, instead of in a command-line argument. The setting is `--token-version`, written as `--token-version=2` after that example change.